**`content_scan` is null on this plugin. That means it's clean, I assume?**

No. In the Claude Enterprise Plugins API, a `null` `content_scan` means that the served version was never scanned, so there is no result in either direction. When a scan exists, the field is an object with three members: `status`, `assessment`, and `reason`. A clean result has `status` set to `completed` and `assessment` set to `pass`.

The object describes one scan only. A version that has been scanned several times reports its newest completed scan, if there is one, even when a later scan is still `processing` or ended as `errored`. The field covers the served version, not a newer version that members aren't served.